An online course platform writes full lesson chapters in bulk with Claude Opus 5.6. One batch request paused, and the developer holds its token but is unsure what the follow-up should contain.

With Resumable Messages (beta, header `resumption-2026-10-08`), the token goes back in a new Message Batch, unstreamed, since batches have no streaming support. Claude needs what it already wrote, so the request ends with a single `assistant` message carrying the `content` blocks from every response in the turn so far. When no block is complete yet, that message is left out. The token is passed in `params` this way:

```json
{
  "resumption": { "type": "enabled", "token": "Er0BCkYIBxgC..." }
}
```

The follow-up may pause too. The developer checks `stop_details` for an `available` resumption again, resends with the token found there, and repeats until the turn ends.